Oskar is testing a server by hand before his client code exists. He wants to fetch one Rust source file and cannot work out where the message should state who is calling and which protocol version it speaks.

A `resources/read` request in the Model Context Protocol (MCP) 2026-07-28 schema asks the server for one specific resource URI, and it carries those details in `params._meta`:

```json
{
  "jsonrpc": "2.0",
  "id": "read-resource-example",
  "method": "resources/read",
  "params": {
    "_meta": {
      "io.modelcontextprotocol/protocolVersion": "2026-07-28",
      "io.modelcontextprotocol/clientInfo": {
        "name": "ExampleClient",
        "version": "1.0.0"
      },
      "io.modelcontextprotocol/clientCapabilities": {}
    },
    "uri": "file:///project/src/main.rs"
  }
}
```

The three `_meta` keys hold the protocol version, the client's name and version, and the client's capabilities, here an empty object. The `uri` sits beside `_meta`, not inside it. Both `_meta` and `uri` are required, so Oskar includes them in his test message.